A film-festival planner's assistant already has three tools, and the developer wants to give it a fourth for checking venue availability. The draft request lists just the new one, on the assumption that it will be added to the rest.

That request would leave the assistant with a single tool. When a Claude Managed Agents agent is updated with `POST /v1/agents/{id}`, the array fields `tools`, `mcp_servers` and `skills` are replaced wholesale, and whatever array is supplied becomes the agent's whole list.

To add one tool, read the agent with `GET /v1/agents/{id}`, then send a `tools` array holding all four entries: the three existing tools plus the new one. Adding an MCP server or a skill works the same way with its own array. An array field left out of the update is preserved, so a tools-only update does not disturb `mcp_servers` or `skills`.